**Troubleshooting: parsing errors in Claude content moderation code (Python SDK)**

These entries apply to moderation code that asks Claude for a JSON verdict with `client.messages.create` and stores the result in `response`. Two prompt styles are covered. The binary style returns `"violation"`, and the risk-level style returns a numeric `"risk_level"`.

**Symptom: `json.loads` fails.** Check what is being parsed. `response.content` holds content blocks, so pick out the first text block and decode its text:

```python
text_block = next(block for block in response.content if block.type == "text")
assessment = json.loads(text_block.text)
```

Next, confirm that the prompt says "Respond with ONLY a JSON object" and "Do not include markdown formatting or code fences in your response." Code fences around the object are not valid JSON.

**Symptom: `KeyError: 'explanation'` with a risk-level prompt.** That prompt requests an explanation only when the risk level is greater than 0, so the key may be missing. Index the first two fields and use `.get` for the third:

```python
risk_level = assessment["risk_level"]
violated_categories = assessment["categories"]
explanation = assessment.get("explanation")
```

**Symptom: `KeyError` on clean messages with a binary prompt.** The explanation is requested only for violations. Look at `"violation"` first, and fall back to `[]` and `None` when it is false:

```python
contains_violation = assessment["violation"]
violated_categories = assessment.get("categories", []) if contains_violation else []
explanation = assessment.get("explanation") if contains_violation else None
```

A function such as `moderate_message(message, unsafe_categories)` then returns `contains_violation, violated_categories, explanation`, so callers always receive three values in the same order.